Claude Tag's Asana connector authenticates to Asana with a credential that belongs to Claude. It does not borrow the credential of any person. That credential is a personal access token created from an Asana seat dedicated to Claude, which an admin enters in the connect form field labeled "Claude's personal access token". Claude uses it when filing tasks or pulling project status in channels where the connector is on.